Watching what an agent does during a scheduled Claude Managed Agents deployment run requires the ID of the session that the run created. That `session_id` is stored on the deployment run, which your code fetches once the session exists. From there, the session's own events show the progress of the work. The webhook that tells your endpoint the session has been created, and that this lookup can begin, is `deployment_run.succeeded`; it is sent for scheduled runs and not for manual ones.